About once a shift, a bakery's order kiosk drops an item at the printing step. The logs show that Claude Sonnet 4.6 returned `"Rye Loaf"`, while the printer's lookup table and the schema both spell it differently:

```json
{
  "type": "string",
  "enum": ["Rye loaf", "Seeded roll", "Plain bagel"]
}
```

The kiosk uses structured outputs, the Claude Platform feature that makes output follow a JSON schema. On Claude Mythos Preview and models numbered 5.5 or lower, including Sonnet 4.6, the feature doesn't guarantee the capitalization of string `enum` and `const` values. The difference typically shows in the first letter of a word that follows a space. JSON outputs and strict tool use (`strict: true` on tools) are both affected.

The API raises no flag: the response completes normally, without an error or a special `stop_reason`. The kiosk should compare item names case-insensitively.